A matter's intake record is meant to survive its closure unchanged. For that reason, the resolution is written as a new block at the bottom of the file, and nothing above it is edited. The file in question is `~/.claude/plugins/config/claude-for-legal/litigation-legal/matters/[slug]/matter.md`, with `[slug]` standing for the identifier of the matter being closed. This append-only instruction to Claude comes from `matter-close`, the skill that closes matters in the litigation-legal plugin of Anthropic's claude-for-legal GitHub repository, and it describes the earlier sections as "the historical intake."